After describing a lookup tool in her request, a yarn shop's developer wonders where to register the function itself so that it runs automatically.

In Anthropic's inventory agent for the Claude API, no such step exists: the one tool, `get_record`, executes in the developer's own Python code. `claude-opus-5-6` returns a `tool_use` block naming the record it wants. The program reads that ID from `block.input["id"]` and searches `RECORDS`, a dictionary of product and supplier records:

```python
RECORDS = {
    "MUG-7": "stock: 140, weekly sales: 45, supplier: SUP-2",
    "SUP-2": "lead time: 4 weeks, minimum order: 200 units",
}

result = {
    "type": "tool_result",
    "tool_use_id": block.id,
    "content": RECORDS.get(str(block.input["id"]), "Not found"),
}
```

An ID missing from the dictionary produces the string "Not found" as the result, so the call still gets a reply. The yarn shop substitutes its own skeins and mills for these made-up entries.